**Q: Can self-hosted Managed Agents sandboxes start from a webhook, with no polling loop? Which platforms are covered?**

Five variants in the `self-hosted-sandboxes/` quickstart, part of Anthropic's claude-quickstarts repository, do this. In place of a host process polling the environment's work queue, they start the sandbox when Claude Managed Agents sends the `session.status_run_started` webhook. They run on Cloudflare Containers, a Cloudflare Worker with no container, Daytona, Modal, and Vercel Sandbox.

All five share one agent and one environment. You create those by running this from the `webhook-demo/` directory:

```
ant apply .
```